Performance on programming work decided which AI models one Indian fintech company would adopt for software development. After evaluating alternatives, its team said it had picked Anthropic's Claude models "for their performance in programming-related tasks." The company was CRED, a platform serving over 15 million users in India, and the account of its selection appears in Anthropic's customer story about it.